**`mcp_toolset` added after the first request (beta)**

`mcp_toolset` is what a Claude API request defines to bring in an MCP server that is connected late through the MCP connector. The definition goes in a `tool_addition` block, the system message block that gives Claude tools mid-conversation. Two beta headers are needed together. One is always `inline-tools-2026-09-15`. The other is a choice between `mcp-client-2026-09-15` and `mcp-client-2026-11-21`.